**Q: Would picking a newer Claude model unlock dynamic filtering for web fetch on my Azure-hosted Microsoft Foundry deployment?**

It would not, because the limit comes from the hosting. A Microsoft Foundry deployment hosted on Azure offers Claude's web fetch tool through the Messages API with all models, but it supports only the basic version:

```json
{"type": "web_fetch_20250910", "name": "web_fetch"}
```

Three features of later versions are therefore unavailable there: dynamic filtering (Claude writes and runs code to filter fetched content before it reaches the context window), response inclusion, and cache bypass. Elsewhere, dynamic filtering works with Claude 4.6 and later models and Claude Mythos Preview, yet an Azure-hosted deployment lacks it on any model. Foundry deployments hosted on Anthropic support all web fetch versions.